# Code review: a Python cost logger for the Claude Agent SDK

**Submitted code**

```python
async for message in query(prompt=prompt):
    if isinstance(message, ResultMessage) and message.subtype == "success":
        print(message.total_cost_usd, message.usage["input_tokens"])
```

**Comment 1: failed runs vanish from the log.** Result messages carry `usage` and `total_cost_usd` whether they report success or an error. A conversation that breaks partway has already used tokens up to that point, so filtering on `success` under-reports spend.

**Comment 2: both fields can be `None`.** The Python SDK types `usage` and `total_cost_usd` as optional. Check each one before reading it.

**Comment 3: budget stops need a different field.** When the subtype is `error_max_budget_usd`, `usage` leaves out the response that crossed the budget. `total_cost_usd` and the per-model breakdown (`model_usage` in Python, `modelUsage` in TypeScript) both include it.

**Comment 4: cache tokens are missing.** Log `cache_creation_input_tokens`, the tokens used to create new cache entries, which cost more than standard input. Also log `cache_read_input_tokens`, the tokens served from existing entries at a reduced rate. In Python they are keys of the `ResultMessage.usage` dict, whereas TypeScript types them on its `Usage` object.

**Revised code**

```python
try:
    async for message in query(prompt=prompt):
        if isinstance(message, ResultMessage):
            if message.total_cost_usd is not None:
                print("cost", message.total_cost_usd)
            if message.usage is not None:
                print("input", message.usage.get("input_tokens", 0))
                print("write", message.usage.get("cache_creation_input_tokens", 0))
                print("read", message.usage.get("cache_read_input_tokens", 0))
except Exception as error:
    print(f"Call failed: {error}")
```

The `try` block is needed because a single-shot `query()` raises after yielding an error result. The logged cost is a client-side estimate and must not be used to bill end users.